**Q: What is Wordsmith, the company in Anthropic's Claude customer stories? Is it software for law firms?**

Its audience is in-house legal teams, meaning the lawyers who work inside a company and serve that organization. Wordsmith builds AI-powered legal technology specifically for those teams, and the product covers three areas: contract review, agreement drafting and system integration. The aim, as Anthropic's customer case study describes it, is to help in-house teams service their organizations more effectively. The case study lists Wordsmith's industry as Legal, its company size as Small, its location as Europe and its product as Claude Code.